A plain text document, in the Claude API citations feature, suits simple text and prose. The API splits it into sentences automatically, so the developer does no chunking. When a response cites such a document, the location is given in character indices that start counting at 0, with an exclusive end index. The other two document types locate passages differently: PDF uses page numbers, and custom content uses block indices.